# A two-turn conversation without resending history (Go)

Asking a follow-up question without repeating the first exchange takes one setup call and one call per turn in the Anthropic Go SDK. The second request below contains only "And in one sentence?", since the server holds the earlier turn. This is a message thread (beta): `NewThread` takes `BetaMessageThreadCreateParams`, and `thread.Send` takes `BetaMessageThreadSendParams`.

```go
thread := client.Beta.Messages.NewThread(anthropic.BetaMessageThreadCreateParams{
	Model:     anthropic.ModelClaudeSonnet5_6,
	MaxTokens: 1024,
	System:    []anthropic.BetaTextBlockParam{{Text: "You are a concise assistant."}},
})

first, err := thread.Send(ctx, anthropic.BetaMessageThreadSendParams{
	Messages: []anthropic.BetaMessageParam{anthropic.NewBetaUserMessage(anthropic.NewBetaTextBlock("What is a goroutine?"))},
})
second, err := thread.Send(ctx, anthropic.BetaMessageThreadSendParams{
	Messages: []anthropic.BetaMessageParam{anthropic.NewBetaUserMessage(anthropic.NewBetaTextBlock("And in one sentence?"))},
})
```